**After my test suite runs, a pile of Claude Managed Agents sessions is left over. What are my cleanup options in Python?**

You can delete a session or archive it, and each action has its own method in the beta namespace of the Anthropic Python SDK. `client.beta.sessions.delete` deletes a session, while `client.beta.sessions.archive` archives one. Both identify the target through the `session_id` argument:

```python
# Delete
client.beta.sessions.delete(session_id="sesn_011CZxAbc123Def456")

# Or archive
client.beta.sessions.archive(session_id="sesn_011CZxAbc123Def456")
```

Have your tests record `session.id` each time they call `client.beta.sessions.create`, then pass those IDs to whichever method you picked. If you didn't keep the IDs, `client.beta.sessions.list()` lists sessions.